**Where in claude.ai is the Require trusted devices toggle, and is its effect on projects reversible?**

Open **Organization settings**, go to the **Capabilities** page, and look under **Remote sessions**. While **Require trusted devices** is on, a private project that someone creates on a trusted device can start out protected. Protection applies to projects in the new projects experience and means people can use the project only on a device they registered as trusted.

Turning the setting off later doesn't undo this: such a project stays protected. That matters for project tags (beta, header `ce-project-tags-2026-10-09`), because an Admin API key isn't tied to a device. Requests for a protected project's tags return the same `404` as for a deleted project, although the project keeps its tags.